**Q: I assumed a DM is the normal way to use an AI assistant and that channels are the exception. Is that true for Claude Tag?**

It works the other way around. In Claude Tag, public channels are the default place to work with Claude. Whenever a request could reasonably go in more than one place, choose the public channel.

A public channel offers three things that a direct message (DM) cannot. Colleagues can build on the work in the thread. Corrections that Claude saves go to the channel's notes and help everyone there. The channel's tools, instructions and routines are set up once and serve all its members.

DMs remain right for work that is only yours, and private channels remain right for work that is only a group's.